The developer of a bike shop's chat assistant wrote his own loop: spot when Claude asks for a stock lookup, run the function, and send the answer back. Each new function adds another branch to it.

The tool runner in the Anthropic Python SDK handles tool calls automatically. It lives in the beta namespace as `client.beta.messages.tool_runner`. Functions decorated with `@beta_tool`, which builds a tool schema from the signature and docstring, go in `tools`, and a `for` loop over the runner drives the exchange:

```python
from anthropic import Anthropic, beta_tool

client = Anthropic()


@beta_tool
def check_stock(part: str) -> str:
    """Check stock for a bike part.

    Args:
        part: The part name
    """
    return "4 in stock"


runner = client.beta.messages.tool_runner(
    max_tokens=1024,
    model="claude-opus-5-6",
    tools=[check_stock],
    messages=[{"role": "user", "content": "Do you have chains?"}],
)
for message in runner:
    print(message)
```

Supporting another lookup means adding its decorated function to `tools`.